Twenty-four tools, split into 4 create, 4 delete, 3 get, 12 list and 1 lookup tool, make up the tool set shown for the Drata plugin in the Claude marketplace. They act on records held in the Drata platform. A shared prefix, `Drata_`, marks all of them; `Drata_getVendor` and `Drata_lookupUserIdentity` are two examples of the naming pattern.